**Is `client_id` the only app credential in a Linked billing pushed authorization request? Our deploy config also has `CLIENT_ASSERTION_FILE`, and I don't know what reads it.**

The request carries a client assertion next to the client ID. In Linked billing (Claude Platform OAuth beta), that assertion is a JWT from your identity provider for your app's **Expected audience**, and `CLIENT_ASSERTION_FILE` names the file that holds it. Two fields send it, shown here in Python with `CLIENT_ID` as your app's client ID:

```python
import os
from pathlib import Path

assertion_file = Path(os.environ["CLIENT_ASSERTION_FILE"])

auth_fields = {
    "client_id": CLIENT_ID,
    "client_assertion_type": "urn:ietf:params:oauth:client-assertion-type:jwt-bearer",
    "client_assertion": assertion_file.read_text().strip(),
}
```

Read the file for each request to `auth.claude.com`, because the JWT in it rotates.